Some Google Workspace login problems in a Claude Enterprise plan or SCIM-provisioned Console organization call for outside help. People may be refused with an out-of-seats error while contracted seats remain, or stay locked out although the SCIM and SSO attributes look the same. An admin may also want to know which email Claude stored for someone at provisioning, or want wrong-email ghost accounts and rogue free organizations removed. In each case, the admin gathers attribute mapping screenshots, the affected person's email and the organization's domain, then contacts Claude's Support team.